Some certificate authorities (CAs) are still being served even when the fingerprint command's output doesn't make that clear. Before removing one install of a Claude Enterprise MCP tunnel, write down a CA still served by an install whose command prints nothing, or still served after a return to the old CA. Your own records supply the old fingerprint, alongside any newly printed one, for an install that is partway through a CA replacement.